The latest version of Claude Security was in public beta as of November 23, 2026, the date of the Claude changelog entry that retired the earlier version. Anthropic describes the latest version as scanning repositories as code changes. It is the version that most projects in Claude Enterprise organizations were automatically moved to once the earlier version could no longer be opened or used to start scans.